**Test plan for an event handler that tracks advisor consultations**

Scope: a client that consumes the session event stream of Claude Managed Agents (beta, header `managed-agents-2026-04-01`) for an agent with an enabled `advisor`, the model that the primary thread consults mid-turn. Advisor models are not offered on Amazon Bedrock. Each consultation runs in its own thread, named `anthropic.advisor`.

**Test 1: typical order.** Feed `session.thread_created`, `session.thread_status_running`, `agent.thread_message_received` (the advice), `session.thread_status_idle` with `stop_reason: end_turn`, and `session.thread_status_terminated`. Expect one recorded consultation with advice.

**Test 2: late advice.** Move the advice after the idle and terminated events. The platform does not guarantee that it comes first, so the handler must still accept it and must not treat termination as proof of delivery.

**Test 3: absent events.** Include no `agent.tool_use` and no `agent.thread_message_sent`. Real consultations put neither on the session stream, because the platform composes the input. The handler must detect the consultation anyway. A separate fixture for the advisor thread's own event list should contain the advice as `agent.thread_message_sent`.

**Test 4: both block types.** Run once with a `text` block and once with `[{"type": "redacted"}]`, whatever model is configured, since a model's policy can change with no API change. Assert that no code waits for advisor thinking, which is never surfaced.

**Test 5: no echo.** Confirm that the client never copies a `redacted` block into an event that it sends. The API rejects such an event with a 400 validation error.

**Test 6: interrupts.** A session-level `user.interrupt` ends the advisor thread with no advice delivered. A `user.interrupt` that carries the advisor thread's `session_thread_id` abandons only that consultation. The handler must tolerate missing advice.

**Test 7: failure.** A failed or interrupted consultation never fails the agent's turn, and the agent continues after a generic notice. The handler must not mark the turn as failed.